**The missing line in a test teardown**

A language-flashcard startup's test suite launches multi-agent deck reviews many times a day. The developer wrote no cleanup step, assuming each conversation's record disappears once the job finishes.

Claude Managed Agents (beta) works differently. Sessions are stateful resources, and their transcripts persist until you delete them. That includes sessions with workflow runs, in which the server executes a program that an agent wrote to run many agents. The end of a run is not a deletion, so a team that wants test transcripts gone has to delete them in its teardown.

The feature's retention status matches this design. It is not eligible for zero data retention (ZDR), with one exception: self-hosted Managed Agents under Legacy ZDR.